A study app for history students shows the supporting passage when a learner hovers over part of an answer. The developer had planned to re-query her content store for that passage after every reply.

The passage is already in the response. She sends chapters to the Claude Messages API as `search_result` blocks, each holding a `content` array of text blocks, with citations enabled. Each `search_result_location` citation has a `cited_text` string, the complete text of the cited block or blocks concatenated. It equals the contents of `content[start_block_index:end_block_index]` joined together.

Suppose a chapter is sent as four blocks, and a citation reports `start_block_index` 1 and `end_block_index` 3. Its `cited_text` is then the whole second block followed by the whole third, since counting starts at 0 and the end is exclusive. She can put that string directly in the hover card.